**Nightly job to pre-generate enrollment links?**

*We batch everything. Plan: a cron job creates Verification Portal links for new Claude Platform user profiles overnight, and account managers email them in the morning.*

Those links would be dead on arrival. An enrollment link, which lets an end customer connect a user profile to their Anthropic organization, works for only about an hour. If it lapses before an admin or owner opens it and logs in, the portal displays **This invitation has expired** and tells the person to ask you for a new one.

Create the link at the moment the end customer asks for it, for example from a button click in your product. Avoid producing it in advance for an email that might be read later.